Claude Duet, Anthropic's proactive agent in research preview, uses the user's existing Claude account. As a result, the memory, skills, apps and connectors that the user has in the Claude app are available in Claude Duet from the first message. Anthropic notes that all of this sits in one thread, the same thread that holds the user's history.